**Extending failure detection beyond a single field**

Checking one field for a model refusal or a failed turn is not enough after a Claude Managed Agents (beta) client moves to sessions with async tools. The existing check on `stop_reason` (`stopReason` in Java and PHP, `StopReason` in C# and Go) stays in place, and two more are added. The client reads `session.error` events from the stream, and on each idle event it inspects `stop_details`, which is `stopDetails` in Java and PHP and `StopDetails` in C# and Go.